`StreamResponse`, `MessageAccumulator`, `Message` and `RawMessageStreamEvent` are the streaming-related types to import in the Claude Java SDK. `StreamResponse` lives in `com.anthropic.core.http`, `MessageAccumulator` in `com.anthropic.helpers`, and the remaining two in `com.anthropic.models.messages`. Together they cover the stream that is opened, its events, the helper that collects them and the final message.

```java
import com.anthropic.core.http.StreamResponse;
import com.anthropic.helpers.MessageAccumulator;
import com.anthropic.models.messages.Message;
import com.anthropic.models.messages.RawMessageStreamEvent;
```